A biotech startup's chief scientific officer worries that larger competitors will outrun his team because they own more computing hardware and employ more bioinformaticians. He is deciding what to fix first.

Anthropic's Claude Science product guide makes an argument that bears on his choice. It says the labs and R&D organizations pulling ahead are not the ones with the most compute or the biggest bioinformatics teams. They are the ones who have "collapsed the distance between a scientist's question and a defensible result." Everyone else, according to the guide, is still paying a "toil tax" on every experiment, and the gap only compounds.

This is Anthropic's claim, made in the foreword that introduces Claude Science, its beta application for life science. If the officer accepts it, the thing to examine is how much toil lies between a question at his bench and a result his team can defend.